21 CFR 812.150(b)(1) applies to a sponsor who evaluates an unanticipated adverse device effect under 812.46(b). The sponsor must report the results of the evaluation to FDA, all reviewing Institutional Review Boards (IRBs) and participating investigators within 10 working days after first receiving notice of the effect. Thereafter it must submit such additional reports concerning the effect as FDA requests. The FDA clinical protocol template in Anthropic's clinical-trial-protocol skill quotes this provision.